Step 3 of vendor-agreement-review, a skill in Anthropic's commercial-legal plugin, has Claude compare each playbook category with the matching part of the contract. Every deviation is written up under fixed labels: **Playbook says** (the team's standard position, quoted), **Contract says** (the exact quote), **Gap** (the type of shortfall), **Legal risk** and **Business friction** (two ratings), **Why it matters** (one or two sentences in plain English), **Proposed redline** (replacement language ready to paste into a markup) and **If they won't move** (the playbook fallback, or "escalate to [person]" if no fallback exists).